The `role` argument of `client.organization.users.update` in the Anthropic Python SDK takes one of two values for a Claude Enterprise member: `user` (a standard member) or `managed` (permissions come from the custom roles on the member's groups). The underlying Admin API call returns 400 if the organization's identity provider controls roles through advanced SSO or advanced SCIM provisioning. The key, read from `ANTHROPIC_API_KEY`, needs `write:members`, plus `write:rbac_groups` for `managed`.

```python
import anthropic

client = anthropic.Anthropic()

user = client.organization.users.update("user_01AbCdEfGhIjKlMnOpQrSt", role="managed")

print(f"id: {user.id}")
print(f"role: {user.role}")
```